Long run times and possible rate limits, depending on usage tier, are the two warnings to weigh before grading a full question set with Claude. In one recorded run, 100 questions were processed at about 6 seconds apiece, with Claude 3.5 Sonnet judging answers from Claude 3 Haiku. Lines such as `Processed 20/100 questions. Current Accuracy: 0.6000` reported progress and the accuracy so far. The run and both warnings belong to the end-to-end evaluation in the Claude Cookbook retrieval augmented generation (RAG) guide, which Anthropic published in July 2024.